The global git config on a Claude Code self-hosted runner (public beta, Team and Enterprise plans) can hold credentials again after the Anthropic git proxy is turned off, provided the order is right. Stop the runners first, since one started with `--use-anthropic-git-proxy` rewrites that config before each session. Then delete `$XDG_CONFIG_HOME/git`, which defaults to `~/.config/git`, and put your own file in place of `~/.gitconfig` or of the file that `GIT_CONFIG_GLOBAL` names.